A seller may want spend, revenue and return on ad spend (ROAS) for each product across Meta catalog ads, Microsoft Shopping, and Google Shopping and Performance Max, with clicks on free listings beside them. The same seller may need the reason a product was disapproved or demoted, or its status in a given country and destination. One Claude marketplace listing says its plugin shows all of these things, and that plugin is Windsor.ai for Shopping Feeds.